**Choosing which pooled budget a Claude apps gateway charges first**

*Multiple pooled budgets per developer. What order, and can I change it?*

On a Claude apps gateway, pooled budgets are monthly limits shared by a group, and `pooled_conflict_rule` in the `admin` block of `gateway.yaml` decides the order they are tried in. It requires v2.1.319 or later and has two values.

`default_order`, the default, starts with the largest limit. Equal limits go in ascending group-name order.

`priority_list` starts with the budgets of the groups you name in `pooled_priority_order`, in the order listed, and then tries any other groups' budgets by group name.

```yaml
admin:
  pooled_conflict_rule: priority_list
  pooled_priority_order: [eng-platform, eng-all]
```

Here `eng-platform` comes first, `eng-all` second, and other groups afterward.